**So once Function is connected, Claude reads my whole health record every time I ask something, correct?**

That isn't how the Function integration works. When you ask a health-related question, Claude pulls only the data it needs to answer that specific question. Your full health record isn't accessed unless it is relevant to what you are asking. If you ask "How's my heart health?", for example, Claude retrieves what is needed for that question. The full record comes into play only when the question itself makes it relevant. The integration, listed as the Function Health connector, is for Function members and is available to Claude Pro, Max, and Ultra users in the United States.